**How to build a few-shot example set for a Claude prompt**

Few-shot prompting, also called multishot prompting, means showing Claude samples of the output you want. These steps apply to current Claude models (Claude 4.6 and later, and Claude Haiku 4.5). The running case is a prompt that labels support tickets.

1. **Start from real work.** Write examples that mirror the tickets the prompt will actually receive.
2. **Vary them.** Add edge cases, and make the samples different enough that Claude won't latch onto an accidental pattern.
3. **Aim for 3–5.** That range produces the best results.
4. **Tag them.** Each example goes in its own `<example>` tag, and the group goes inside `<examples>`. The tags let Claude tell a sample apart from an instruction.
5. **Get a review.** Claude can assess your set for relevance and diversity, and it can write further examples modeled on the ones you began with.
6. **Keep names stable.** Pick descriptive tag names and use the same ones across your prompts.

The assembled prompt looks like this:

```xml
<instructions>
Label the ticket as billing, bug, or other.
</instructions>

<examples>
  <example>Ticket: I was charged twice. Label: billing</example>
  <example>Ticket: The export button does nothing. Label: bug</example>
  <example>Ticket: Checkout crashes before I can pay. Label: bug</example>
  <example>Ticket: Do you have an office in Lisbon? Label: other</example>
</examples>

<input>
{{TICKET}}
</input>
```

`{{TICKET}}` is a placeholder for the text to classify. The third sample is the edge case: it mentions payment but describes a defect. Placing `<example>` elements inside `<examples>` follows the general practice of nesting tags whenever content has a natural hierarchy.